**My advisor says there is no shortcut: you skim hundreds of papers to find the dozen that count. Where would Claude save me any time?**

The time comes out of the mechanical sorting. A thorough literature review does mean getting through hundreds of papers to find the few that matter, and Claude speeds that up in three ways. It searches databases systematically, it judges how relevant each paper is to the specific research questions you gave it, and it organizes the findings. That leaves your hours free for synthesis and original analysis. Since relevance is measured against your own questions, state them clearly when you begin.